**When a Claude sign-in refresh goes unanswered**

A refresh request in the sign-in with Claude beta might bring back nothing at all, or a 429 or 5xx status. The correct move is to send the same `refresh_token` once more, treating any `retry-after` header as the minimum wait. The first attempt may have completed even though the app never received new tokens. In that case the person has to go through a fresh sign-in, and the error that signals it is `invalid_grant`.